**`/employment-legal:matter-workspace close <slug>`**

The `close` subcommand archives a matter, meaning one client engagement's folder, in the employment-legal plugin from Anthropic's claude-for-legal repository. It directs Claude to confirm that `matters/<slug>/` exists, append a "Closed" entry carrying today's date to that matter's `history.md` event log, and move the folder:

```
matters/<slug>/  →  matters/_archived/<slug>/
```

One more step is conditional. If the matter being closed was the active one, the `Active matter:` line in the practice-level CLAUDE.md is set to `none — practice-level context only`.